**Can Claude set its own reasoning length on Microsoft Foundry?**

Yes: a Messages API request can leave the amount of reasoning to the model, so routine inputs stay fast and hard ones get more thought. When Foundry is hosted on Anthropic, 17 models offer this: Claude Haiku 5.5; Claude Sonnet 4.6, 5, 5.5 and 5.6; Claude Opus 4.6, 4.7, 4.8, 5, 5.5 and 5.6; Claude Mythos 5, 5.1 and 5.2; and Claude Fable 5, 5.1 and 5.2. This is adaptive thinking on Microsoft Foundry (hosted on Anthropic), and it takes no `budget_tokens`.